**`/btw` in Claude Code**

`/btw [question]` is a Claude Code command for asking a side question about the current session. The exchange is not added to the conversation, so the history of the main task stays as it was. As with other Claude Code commands, `/btw` is recognized only at the start of a message, and the text after the name becomes its argument.

```
/btw which file did we change first?
```